**Q: We're about to turn off persistent MCP approvals in our third-party Claude Desktop deployment. I assume that only hides the option going forward and whatever people already saved keeps working?**

No, it affects saved approvals too. When `mcpPersistentAlwaysAllowEnabled` (boolean, default `true`, since 1.24012.9) is off in Claude Desktop on 3P, approvals already saved in the Claude tab stop applying, and even read-only tools of known connectors ask. Scheduled tasks reuse no approvals either, unless `mcpScheduledTaskApprovalLifetimeDays`, the number of days a scheduled task may reuse a persistent approval, is 1 or more. Code behaves differently: hooks and allow rules at the user or project level continue to apply there.